Conversation history, projects, memory, and uploaded files in Claude Desktop stay on the user's device when the deployment is managed with the Enterprise Admin Console. Anthropic doesn't store them. Local storage doesn't mean the content never leaves the device, though. Whatever Claude reads becomes part of the conversation, and the conversation goes to the organization's inference provider, where data handling differs by provider.